**Q: I'm new to this and not sure my team fits. What kinds of work is Moody's Credit MCP meant for?**

Six uses are named on the Claude marketplace listing for Moody's Credit MCP: credit analysis, risk management, relationship management, ratings advisory, investment research and market analysis. Each comes with a short description. Credit analysis covers assessing creditworthiness, risk management covers monitoring credit risk, and relationship management covers evaluating credit health quickly. Ratings advisory concerns ratings methodologies and peer benchmarks, investment research concerns relative value and risk, and market analysis concerns sector trends and credit risk signals.